**The `resumption-2026-10-08` beta header**

`resumption-2026-10-08` is the beta header for Resumable Messages, which lets one Claude turn span several requests. On the opening request it travels with the body field `"resumption": {"type": "enabled"}`, and that field carries no token yet. The Python SDK takes the header through `betas`:

```python
from anthropic import Anthropic

client = Anthropic()

with client.beta.messages.stream(
    model="claude-opus-5-6",
    max_tokens=32768,
    messages=[{"role": "user", "content": "Write a 20,000-word history of compilers."}],
    resumption={"type": "enabled"},
    betas=["resumption-2026-10-08"],
) as stream:
    response = stream.get_final_message()

print(response.stop_details)
```

The call to `get_final_message()` returns the response once the stream ends.